**Should my MCP elicitation URL point straight at the third-party authorize endpoint?**

*My server is on the web and runs an authorization code flow with an outside service. Linking directly seems like the fewest hops.*

A direct link leaves out the page that confirms who clicked. For web-accessible servers, the Model Context Protocol (MCP) specification (2026-07-28) gives a common, non-normative anti-phishing pattern: point the URL mode elicitation (the mode that sends users to an external URL) at your own "connect URL" instead.

```
https://mcp.example.com/connect?...
```

That page must ensure the person who opened it is the user for whom the elicitation was generated. Once it has, it can send them to the third-party authorization server for a normal OAuth flow:

```
https://example.com/authorize?...
```

The pattern is an example, but confirming that the same user starts and completes the flow is a **MUST**.